Lena manages two small ventures, a dog-walking service and a weekend market stall, and has an AI messaging identity in mind for each. Before she connects her assistant, she wants to know whether one connection would reach the messages and contacts of both.

With Inkbox, the Claude marketplace plugin that gives an AI assistant its own email address, phone number, SMS and iMessage, it would reach only one. The Inkbox listing states that everything runs against a single identity that the user chooses when connecting, and that every action is scoped to that identity's own data. If Lena picks the dog-walking identity at connection time, the emails the assistant reads, the texts it sends and the contacts it looks up all belong to that identity.